Declaring struct fields for a Go service that handles a Bedrock agent's saved notes, Viktor guesses that every returned type has "Bedrock" in its name. His guess fits the revisions but not the notes.

The Anthropic Go SDK names these beta types differently per service. Methods of `client.Beta.Bedrock.MemoryStores.Memories`, which manage the entries of a Bedrock memory store, return types without "Bedrock": `BetaManagedAgentsMemory` from `New`, `Get` and `Update`, a page of `BetaManagedAgentsMemoryListItemUnion` from `List`, and `BetaManagedAgentsDeletedMemory` from `Delete`. Methods of `client.Beta.Bedrock.MemoryStores.MemoryVersions`, which access versions of those memories, use `BetaManagedAgentsBedrockMemoryVersion`, directly from `Get` and `Redact` and as a page from `List`.

```go
type noteView struct {
	Memory  *anthropic.BetaManagedAgentsMemory
	Version *anthropic.BetaManagedAgentsBedrockMemoryVersion
}
```

Params types in both services do include the word, as in `anthropic.BetaBedrockMemoryStoreMemoryGetParams`.